Transcripts, the readable copies of messages in a Safety Case (an Enterprise Frontier Safeguards investigation request, beta), expire from `transcripts/flagged/` in an Amazon S3 Case bucket after up to 30 days. Safety Cases, Safety Notices and responses last much longer by default: 2,555 days, about 7 years. Copy a Transcript to other storage if you need it past its expiry. Don't edit the lifecycle rules directly, because a bucket that lacks a required rule or adds an expiry rule fails **Test setup** or a later check.